`$client->beta->environments->delete()` removes a Managed Agents environment, subject to one condition: no sessions may reference it. The method is part of the Claude PHP SDK's beta namespace and takes the environment ID. A session references an environment when it was created with that environment's ID in the `environmentID` argument.

```php
// Only if no sessions reference the environment
$client->beta->environments->delete($environment->id);
```